**Q: Which permission and model restrictions does Claude Code honor from the Enterprise Admin Console JSON?**

In the JSON on the console's **Claude Code** page, these apply with the values shown:

- `permissions.deny` and `permissions.ask`: a list of rules
- `permissions.disableBypassPermissionsMode` and `permissions.disableAutoMode`: `"disable"`
- `permissions.blockReadsOutsideWorkingDirectories`: `true`
- `deniedModels`: a list of models
- `maxEffortLevel`: an effort level

For example:

```json
{
  "permissions": {
    "disableBypassPermissionsMode": "disable",
    "disableAutoMode": "disable",
    "blockReadsOutsideWorkingDirectories": true
  }
}
```

Claude Code ignores `permissions.allow`, `permissions.defaultMode`, and `model` in this JSON. Make sure that deny settings are real lists, since a value like `"deniedModels": 5` denies nothing.